**Requirements for an England & Wales trial witness statement**

Four conditions attach to a trial witness statement in England & Wales prepared for the Business & Property Courts or any CPR-governed proceeding: the words are the witness's own, argument is excluded, the documents used to refresh the witness's memory are identified, and both the required confirmation of compliance and the legal representative's certificate are included. Anthropic's litigation-legal plugin, in its deposition-prep skill, sets out these conditions and states that they come from PD 57AC.